A commercial lawyer receives the other side's draft of a services agreement by email. She needs to mark where it departs from her team's standard positions, and she does not want to copy the text into a separate tool and paste the edits back afterward.

With Claude for legal teams, Claude works inside Word and Outlook, the applications where legal teams already draft and negotiate. She can have Claude review the counterparty paper, meaning the draft written by the other party, against her team's playbook. The edits appear as tracked changes, and she does the review without leaving the document. Anthropic presents this under the heading "Works where you do."